Legal research, docket analysis and case strategy work can be done inside Claude with citations leading back to the original material. Access comes from Clio Library and Clio Docket, and the reasoning help comes from Clio's legal AI agent, Vincent. The integration that brings Vincent's legal intelligence into Claude is the Clio plugin, found in the Claude marketplace.